A novelist who codes wrote a script in 2024 to check her manuscripts for continuity slips, such as a character's eye color changing. With a sequel finished, she runs it again, and the Claude API rejects the request for `claude-3-opus-20240229`.

Her script asks for Claude Opus 3, which has been retired. Anthropic deprecated the model on June 30, 2025, the day it notified developers, and retired it on January 5, 2026. A retired model is no longer available, and on the Claude API the Messages API returns a 404 `not_found_error` for it.

Anthropic lists `claude-opus-4-8` as the recommended replacement for Claude Opus 3. She replaces the old ID with `claude-opus-4-8` and first tries the script on a chapter with known slips, which shows how the new model performs on her task.